**Q: Does the Zoom plugin's phone skill have patterns for texting customers or for a live calls dashboard?**

It has a scenario for each. The `build-zoom-phone-integration` skill, in the partner-built Zoom plugin in Anthropic's knowledge-work-plugins repository, describes an SMS engagement workflow for Zoom Phone built with the URI scheme `zoomphonesms://` and `zp-sms-log-event`. It also describes a real-time operational board driven by `phone.*` webhook events. For the SMS case, note that the skill lists SMS readiness among the account prerequisites to provision first, alongside a Zoom Phone license and admin setup. For the board, it chains to the plugin's webhooks skill for event delivery and signature validation.